**Claude for Excel flagged Triangles!K47. Fastest way to get there, and can I just accept the fix?**

Click the reference in the Claude for Excel sidebar, and Excel jumps straight to that cell. A sheet reference like Triangles!K47 names the sheet (Triangles) and the cell (K47).

Look before you accept. Check the formula in the cell and the pattern in the cells around it, and only then agree to a change. In Claude Academy's reserve review example, K47 held a hard-coded development factor of 0.987, while every other cell in column K pulled from the LDF table on Methodology!B14. Comparing the flagged cell with its neighbors lets you confirm that kind of break for yourself.